The `--settings` flag is how fast mode, Claude Code's higher-speed and higher-cost configuration, gets into a non-interactive session outside a cloud session. To use `/fast` there, start the session with fast mode in the `--settings` value. This command runs one prompt on Opus 5.5 in fast mode:

```bash
claude -p "Summarize this project" --model claude-opus-5-5 --settings '{"fastMode": true}'
```

If you toggle fast mode afterwards, the change affects that session only.